**No built-in filter on the URLs Claude opens**

Neither the Claude API nor the SDK screens navigation targets by default. The API applies no filtering to the addresses Claude opens in a browser, and the SDK performs a URL check only when you have given it one to run. A developer who wants `navigate` limited to the sites a task needs has to write that check. In the browser toolset, which is in beta in Anthropic's Python and TypeScript SDKs, the check is called a URL policy (`url_policy` in Python, `urlPolicy` in TypeScript).